**Moving an async tool loop to Claude Haiku 5.5: anything to change?**

*It currently runs on `claude-opus-5-6`. When a late result and a user message are both pending, we bundle them into one message, result first.*

Bundling is the usual approach for async tools on the Claude Messages API, but change it for Claude Haiku 5.5. That model disregards a late result (the `tool_result` sent after a call's first `"running"` answer) more often when the user's text shares the message.

Split the delivery into two requests. The first carries the ready result. After Claude responds, the second carries the user's text. Two back-to-back `user` messages in one request won't separate them, because the API merges consecutive `user` messages. When no result is ready, send the user's message as usual.